Deploy, one of six stages in Anthropic's AI-native SDLC playbook, uses layers of agentic review in place of humans reviewing every line of code. Human review is reserved for regulated and critical code. Governance is enforced as the AI acts, with hooks serving as approval gates. The playbook contrasts this with the traditional software development lifecycle (SDLC), where governance occurs in review cycles, often inconsistently.